Staff at a consulting firm keep asking their admin, Oluwaseun, how long Claude holds on to what it remembers about them and about their client projects. He wants a short answer for the internal wiki.

The firm is on an Enterprise plan with the new unified Claude experience (Chat and Cowork unified) and has a custom data retention setting, the organization-level period in Organization settings. The answer depends on the kind of memory:

- Account memory is covered by the custom data retention setting for chats.
- Project memory is deleted when the project is deleted, including when the project data retention period deletes it.

His wiki entry needs one exception. Custom data retention doesn't cover the memory of members who have left the organization, so he shouldn't tell colleagues that the retention period clears what Claude remembered for departed consultants.